Hebbia is a financial services AI platform listed on the Claude Marketplace under the label "Powered by Claude". Teams in banking, investing, and advisory use it for three kinds of activity: doing research, running diligence, and building the work they deliver. The listing carries the tagline "Make every deal and investment decision with everything your firm knows."